**Q: I'm new to the claude-for-legal repository. Can you walk me through what happens, start to finish, when the handbook skill in the employment plugin runs?**

The `handbook-updates` skill in Anthropic's employment-legal plugin follows a five-step workflow:

1. **Get the change.** Establish the section, the new language and the reason.
2. **Diff against current.** Show the old wording against the new.
3. **Find cross-references.** Search the handbook for references to the changed section.
4. **State supplement impact.** Assess each state supplement, meaning a state-specific addition that modifies a handbook section.
5. **Promise check.** Ask whether the change reduces something the old version promised.

The findings go into a written output that ends with a ready-to-publish checklist. Approval of the change stays with HR or legal leadership.